**Annotated snippet: two JavaScript helpers for a hillclimb results page**

The session that proposes changes in an eval hillclimb (the round-by-round improvement loop of the Claude API eval workflow) reads no transcripts itself. A custom results page, built in addition to `report.html`, therefore comes from a script. The helpers below are illustrative local functions, not part of any SDK.

```js
const esc = (v) => String(v).replace(/[&<>"']/g, (c) => `&#${c.charCodeAt(0)};`);

function costCell(cost) {
  return cost == null ? "not measured" : esc(`$${cost}`);
}

// safePath: already checked to be a regular file inside the flow directory
function artifactCell(safePath, isTestSplit, gradeDependsOnIt, readText) {
  if (gradeDependsOnIt && !isTestSplit) {
    return `<pre>${esc(readText(safePath))}</pre>`;
  }
  return `<a href="${esc(safePath)}">open file</a>`;
}
```

`costCell` fills the cost column of the variants table, which leads the results. Each variant's row there also has its one-line change, held-out score with interval, train score and guardrail columns, with the best variant marked. A cost that could not be computed prints as "not measured" and never as `$0`.

`artifactCell` defaults to a link. Transcripts, tool results and large artifacts multiply by cases x reps x rounds when inlined: 40 cases, 3 reps and 5 rounds would put 600 transcripts in one file. Only the artifact that the grade depends on is shown inline.

The `isTestSplit` condition protects the held-out set. The proposing session must not see held-out content, and nothing the page shows about a test case may shape the next change. Moving the work into a script does not secure that by itself, because the session reads whatever was embedded as soon as it opens the page to check the result.